One encryption key already exists in the Google Cloud project of a hiking route planner: the key made for its Cloud Storage bucket. The developer is about to give the Claude workspace a key too, and reusing that one looks like less work.

Under Enterprise Frontier Safeguards (EFS, in beta), these should be two keys. Customer-owned storage keeps a workspace's Sealed Safety Data in a bucket in your own cloud account, and that bucket has its own key. A customer-managed key attached to the workspace should be a different key from the bucket's.

The choice needs care up front, because attaching a customer-managed key to the workspace is permanent. The developer should leave the bucket's key to the bucket and settle on a separate key for the workspace before attaching it.